Back up first, and only once: switching a Docker Compose Claude Enterprise MCP tunnel to a new self-supplied certificate authority (CA) overwrites the old CA's files before setup runs. Print the old certificate with `sudo cat data/own-ca/ca.crt`, store it beside the old `ca.key` in your secrets manager, and retain the pair until the old CA is revoked, since a return to it needs them. Then, in the deployment directory (the first host's, if hosts were added), copy the new files from `/path/to` into `data/own-ca/` and run `setup`:

```bash
sudo install -m 0400 -o 65532 -g 65532 /path/to/ca.crt /path/to/ca.key data/own-ca/ &&
  docker compose run --rm -T setup
```